`tfcompat`, the offline breaking-change tool in anthropics/terraform-provider-anthropic, has blind spots that its README lists. It cannot detect anything that calls the API, which covers `Configure`, read, create, update, delete, and import. The contents of files that the provider reads are also outside its reach. In addition, it says nothing about how Terraform versions other than the one it ran with behave.